**gcloud-side error: "not in permitted organization". Running the link command from Anthropic's Verification Portal. Fix?**

That error points to a domain-restricted sharing policy, which allows IAM grants only to members of your own Google Cloud organization. The same problem can also be worded as "do not belong to a permitted customer".

The command grants a role to Anthropic's verifier service account, and the policy blocks that grant. Ask your Google Cloud organization admins to let this project grant a role to that service account; the command names it, so you can pass the name along. Then run the command again. A change to the policy can take up to 15 minutes to apply.